# How to get a first reply from Claude Models on Google Cloud (Anthropic managed) in Python

Claude Models on Google Cloud (Anthropic managed) lets you call Claude through your own Google Cloud project. Anthropic operates the Claude API, and Google Cloud handles access. These steps assume Python 3.10 or later, an account with `roles/claude.user` on the project, and a sign-in with Application Default Credentials (`gcloud auth application-default login`). They also assume a terminal where `ANTHROPIC_GOOGLE_CLOUD_PROJECT` holds your project ID and `ANTHROPIC_GOOGLE_CLOUD_WORKSPACE_ID` holds your workspace ID. Stay in that terminal throughout.

**1. Install the SDK with its Google Cloud extra.**

```bash
pip install -U "anthropic[google_cloud]"
```

**2. Save this as `first_reply.py`.**

```python
from anthropic import AnthropicGoogleCloud

client = AnthropicGoogleCloud()

message = client.messages.create(
    model="claude-opus-5-5",
    max_tokens=1024,
    messages=[{
        "role": "user",
        "content": "Hello, Claude",
    }],
)
print(message)
```

The constructor takes no arguments here, because the client resolves your Google credentials itself.

**3. Run it.**

```bash
python first_reply.py
```

The whole message prints, and Claude's reply is in its `content`. This request is billed through Google Cloud Marketplace like other usage.

**4. Confirm which project served the request.**

```bash
echo "$ANTHROPIC_GOOGLE_CLOUD_PROJECT"
```

The value should be the ID of the project that you or your admin prepared. The client takes its project ID from this variable, and the project set in gcloud can be a different one, so the variable is the thing to check.

Should the client report a missing workspace ID, export both variables again in the same terminal, using your own IDs:

```bash
export ANTHROPIC_GOOGLE_CLOUD_PROJECT="my-project-id"
export ANTHROPIC_GOOGLE_CLOUD_WORKSPACE_ID="wrkspc_01AbCdEf23GhIj"
```